**`thread_unsupported_request` (400)**

`thread_unsupported_request` is the `error_code` returned with status 400 when a Claude Messages API request uses a feature or an organization setting that message threads don't support. Message threads are a beta feature (header `message-threads-2026-08-12`) that keeps a conversation on the server through the `thread` parameter. Remove the feature from the request, or send the full conversation without `thread`. Some 400 errors on thread requests carry no `error_code` at all. Examples are a continue request with no `previous_message_id` and a continue request that includes `system` or `tools`.